`client.beta.agents.create()` in the Anthropic Python SDK creates a Claude Managed Agents (beta) agent. To wrap an MCP server, pass it an `agent_toolset_20260401` entry plus one custom tool per MCP tool. The script authenticates with your Claude API key (`ANTHROPIC_API_KEY`), so run it wherever you create agents, not on the worker host. It needs `mcp` 1.24 or later and sets no `permission_policy`, which you should add to each tool.

```python
import asyncio
from typing import Any, cast
from anthropic import AsyncAnthropic
from mcp import ClientSession
from mcp.client.streamable_http import streamable_http_client

MCP_SERVER_URL = "http://mcp.internal.example.com:8000/mcp"


async def main() -> None:
    async with (
        streamable_http_client(MCP_SERVER_URL) as (read, write, _),
        ClientSession(read, write) as mcp_session,
        AsyncAnthropic() as client,
    ):
        await mcp_session.initialize()
        listed = await mcp_session.list_tools()
        agent = await client.beta.agents.create(
            name="Internal tools agent",
            model="claude-opus-5-6",
            tools=[
                {
                    "type": "agent_toolset_20260401",
                    "configs": [
                        {"name": "web_search", "enabled": False},
                        {"name": "web_fetch", "enabled": False},
                    ],
                },
                *[
                    {
                        "type": "custom",
                        "name": tool.name,
                        "description": tool.description or tool.name,
                        "input_schema": cast(Any, tool.inputSchema),
                    }
                    for tool in listed.tools
                ],
            ],
        )
        print(agent.id)


asyncio.run(main())
```